**Code review: labeling local sessions by `product_surface` (Python)**

This function processes session objects from the Compliance API's local session list, a Claude Enterprise feature covering conversations on users' machines (some product coverage is in beta). `product_surface` names the product that a session came from.

```python
def label(session):
    surface = session["product_surface"]
    if surface.startswith("office_agents"):
        return "Microsoft 365"
    if surface in ("cowork", "claude_code", "claude_science"):
        return surface
    raise ValueError(surface)
```

**1. It crashes on `null`.** The field is `null` when the product was not recorded, so `startswith` fails.

**2. The prefix test mislabels Google sessions.** Only `office_agents/excel`, `office_agents/powerpoint`, `office_agents/word`, and `office_agents/outlook` are Claude for Microsoft 365. The values `office_agents/google_docs`, `office_agents/google_sheets`, and `office_agents/google_slides` are the Google add-ins.

**3. Bare `office_agents` is ambiguous.** It means either family with the app unrecorded, and no other field settles which one. Do not default it to Microsoft 365.

**4. A known value is missing.** `claude_in_chrome` identifies the built-in chat of the Claude in Chrome extension.

**5. Raising on unknown values is brittle.** New product surfaces ship over time. Pass unrecognized values through, and ignore unexpected fields.

```python
M365 = {"excel", "powerpoint", "word", "outlook"}
GOOGLE = {"google_docs", "google_sheets", "google_slides"}

def label(session):
    surface = session.get("product_surface")
    if surface is None:
        return "not recorded"
    if surface == "office_agents":
        return "add-in, app not recorded"
    prefix, _, app = surface.partition("/")
    if prefix == "office_agents" and app in M365:
        return "Microsoft 365"
    if prefix == "office_agents" and app in GOOGLE:
        return "Google add-in"
    return surface
```

**6. Recompute the label on every sync.** The value follows the session's most recent activity. Recording of the Google values began on October 5, 2026, so a Google add-in session last active on or before that day can show `office_agents`, then change to its Google value when the user resumes it.